API keys and Workload Identity Federation are both among the authentication options for the Anthropic Go SDK, the Go library for the Claude API. One kind of API key carries an extra step. When the key is a personal key or a service account key and it is scoped to the organization, the request has to name a workspace by putting the workspace ID in the `anthropic-workspace-id` header. The Go SDK has a per-request option for setting that header.